Looking at the bottom of the baseline results for a Claude-powered astronomy homework helper, a developer sees several very low scores and starts drafting prompt edits to fix them. He has not yet opened any of those cases.

The `/claude-api hillclimb` workflow, which tunes a Claude app in rounds against a fixed eval, puts a grading spot-check ahead of round 1. Take a handful of the lowest-scoring baseline cases and read three things for each: the model's actual output, the reasoning of the judge that graded it, and the expected value. Then ask whether the judge graded fairly and whether the ground truth, the stored correct answer, is really correct.

If an answer key lists the wrong planet or the rubric is mistaken, every round would chase a fix for what is actually a measurement error.